`docket-watcher`, a Claude Managed Agent template in Anthropic's anthropics/claude-for-legal repository, treats court filings as untrusted input even though they are public records. Its README explains that the filer controls the text and can embed prompts, URLs and instructions aimed at the agent. The template responds with three-tier isolation, splitting the work among `docket-reader`, `deadline-mapper` / Orchestrator and `tracker-writer`.